The OpenTelemetry `service.name` for Code in Claude Desktop changed in v18.19841.1 (2026-12-01). When no service name was set, the value became `claude-code-desktop` in place of `claude-code`. An unset service name is often the case on SSH hosts and in WSL. Dashboards, alerts and filters that match `claude-code` should be updated so that they also match `claude-code-desktop`.